Elena wants her team's Claude Code work tied to a named Project, and she wants that choice saved in a settings file so nobody has to type it each morning. She added `CLAUDE_CODE_ATTRIBUTION_PROJECT` to the file's `env` block, the key that sets environment variables for every session, and it was ignored.

Claude Code reads `CLAUDE_CODE_ATTRIBUTION_PROJECT` from the launch environment only, which is the environment that Claude Code is started from. On v2.1.305 or later, it ignores the variable in the `env` of every settings file, so moving the entry among user, project, local, and managed settings won't help.

A dedicated settings key covers Elena's case: `attributionProject` names a Project in a settings file. She removes the `env` entry and uses that key. A teammate who prefers the variable can export it in the shell before running `claude`.